**Checking whether a file can be downloaded**

Only files created by skills or the code execution tool can be downloaded from the Claude Files API, and trying to download an uploaded file returns a 400 error. A file's metadata settles the question in advance, since a downloadable file shows `"downloadable": true`. To get the information for one particular file from its ID, the Python SDK provides `retrieve_metadata`:

```python
file = client.files.retrieve_metadata(file_id)
```